One set of users can hold roles in several Claude child organizations while being defined only once, at the parent organization. Admins of each child organization assign the roles within their own organization. In centralized management, an Enterprise plan beta managed at admin.claude.com, these shared collections of users are called groups. None can be hidden from Enterprise child organization admins for now: all of them see every group under the parent until group availability arrives.